# Day one with a new organization: what the Security posture check produces

Your first run for an organization is the first one in which the Compliance API's Security posture endpoint returns a 200 for it. The daily check then compares that response with the attestation activities your SIEM stored from the Activity Feed. Three controls illustrate three possible outcomes.

**A clean match.** For `directory_sync_enabled`, the store holds an `attested` activity with `accepted_risk`, created at `2026-10-20T15:04:00.220114Z`. The response shows `failed_check_accepted_risk`, `in_force`, and the same time in `attested_at`. This is row 1 of the decision table, a Match.

**Nothing to compare.** For `allowed_invite_domains`, the store is empty, and the response shows `descriptive` with a `null` `attestation`. Rule S4, which skips `descriptive`, `not_applicable`, and `not_evaluated` entries, sets it aside.

**A gap.** For `oauth_conditional_access`, nothing is stored, but the response carries an `attestation` whose `state` is `review_due`. That fits row 10, Look into.

The gap calls for a placeholder, a record that fills in for what one source lacks and is kept away from real stored activities. On later runs, rows 10 and 11 (a `failed` status with a `null` `current_value` and no stored `control_failed` attestation) require reading the feed again and waiting 15 days, the reach of the daily re-read, before storing and flagging. On a first run, you store it right away and nobody reviews it.

Build the record from the response entry and mark it as having no activity. The decision table reads it as an `attested` activity at that `attested_at`, with whatever value pairs with its `status`, if any. So on run 2, with an unchanged response, `oauth_conditional_access` fits row 5, Expected, and you act once on `review_due`.